Several Claude API credentials can be available to the same program, and the Claude SDK has to choose among them. A credential handed to the SDK in code is preferred over the API key variable in the environment. A sign-in from the `ant` CLI and Workload Identity Federation aren't even looked for, by the SDK or by the CLI, while that variable, `ANTHROPIC_API_KEY`, is set.